**`CLAUDE_CODE_DEBUG_LOG_LEVEL=verbose`**

`CLAUDE_CODE_DEBUG_LOG_LEVEL`, when set to `verbose`, makes Claude Code log more granular details about hook matching, the step that decides which hooks apply to an event. The additional lines include hook matcher counts and query matching. Hook details are written to the debug log file, which `claude --debug` places at `~/.claude/debug/<session-id>.txt`.

```bash
CLAUDE_CODE_DEBUG_LOG_LEVEL=verbose claude --debug
```